A contractor named Adaeze is learning a university's Terraform code and wants to look at a handful of Claude Tag Bundles to see what the records contain. Pulling every one is more than she needs for a first look.

The `anthropic_beta_claude_tag_bundles` data source in the Anthropic Terraform provider, which is in public beta, has two optional arguments: `betas` and `max_items`. The second one answers her need. `max_items` is a Number that sets the maximum number of items to fetch.

```hcl
data "anthropic_beta_claude_tag_bundles" "sample" {
  max_items = 5
}
```

This block fetches at most five Bundles. When Adaeze wants the complete list, she can remove the argument or set it to 0, because all items are fetched in both cases. A value of 0 therefore means no limit, and it does not produce an empty result.